Some sourcing events start because of a problem flagged as caused by a supplier, which raises the question of whether that same supplier should be asked to quote again. That decision stays with the buyer. The implicated supplier shows up as the incumbent, and the list of candidates notes that re-inviting it is up to the buyer rather than making the choice. Claude for Manufacturing sets this rule in step 8 of its `supplier-quote-request` skill.